# Briefing: The Claude Skills Cookbook

**What it is.** Anthropic publishes the Claude Skills Cookbook in the `skills/` directory of the GitHub repository anthropics/claude-cookbooks. It is a guide to Claude's Skills feature for generating documents, analyzing data and automating business work. Skills are packages of instructions, executable code and resources that give Claude capabilities for specific tasks. Both sides of the feature are covered: using the built-in skills that create Excel, PowerPoint and PDF files, and building custom skills for specialized workflows.

**Connection to Anthropic's apps.** The cookbook says that these Skills power Claude's ability to create and edit documents directly in Claude.ai and the desktop app. For a look at that capability, it refers readers to Anthropic's "Claude Creates Files" announcement.

**What the cookbook lists as key features.** The first is progressive disclosure, meaning that skills load only when needed. Three more follow:

- A financial focus, with real-world examples for finance and business analytics.
- Custom skills development, in which readers learn to build and deploy their own skills.
- Production-ready examples, described as code that can be adapted for immediate use.

**Data supplied.** The financial focus comes with four datasets in `sample_data/`, which the cookbook calls realistic. Two are CSV files: `financial_statements.csv` holds quarterly P&L, balance sheet and cash flow data, and `budget_template.csv` holds a department budget with variance analysis. Two are JSON files: `portfolio_holdings.json` is an investment portfolio with performance metrics, and `quarterly_metrics.json` contains KPIs and operational metrics.